**On Windows I piped some text into `claude`, hoping the session would open with it loaded. It quit with exit code 1. Bug?**

That's the expected behavior from v2.1.287. Without `-p`, `claude` starts an interactive session, which needs a terminal for keystrokes. When stdin is piped, redirected, or supplied by the launching program, Claude Code on Windows can't fall back to the console for input yet. It prints `Claude Code can't read the keyboard here` to stderr and exits with code 1 instead of starting the interface.

For interactive work, run `claude` directly in Windows Terminal, PowerShell, or Command Prompt, without piping or redirecting its input. To send the piped text as a prompt and print the reply, add `-p`:

```text
echo "your question" | claude -p
```